**Which Google Cloud values a Claude Code GitHub Actions repository stores**

After setting up Workload Identity Federation so that Google Cloud trusts GitHub's OIDC (OpenID Connect) token, you have two values to hand to a Claude Code GitHub Actions workflow that uses Google Cloud's Agent Platform. One is the identity provider's full resource name, and it belongs in a repository secret called `GCP_WORKLOAD_IDENTITY_PROVIDER`. The other is the dedicated service account's email address, which you save as `GCP_SERVICE_ACCOUNT`. The workflow's Google Cloud sign-in step reads both:

```yaml
workload_identity_provider: ${{ secrets.GCP_WORKLOAD_IDENTITY_PROVIDER }}
service_account: ${{ secrets.GCP_SERVICE_ACCOUNT }}
```